A teammate in your organization may have registered a Google Cloud bucket for customer-owned storage in Enterprise Frontier Safeguards (beta) before you tried. Your own registration then fails, since Anthropic already has a record of that bucket, known as an External Storage. Look the record up with `GET /v1/organizations/external_storage` in the Admin API and take its `id` for the steps that follow. The error code signaling this case is `storage_already_registered`.